The Zscaler plugin is listed in the Claude marketplace at claude.com/marketplace/plugins/zscaler and is used to manage the Zscaler cloud security platform. Its listing names four kinds of work: creating and managing policies, troubleshooting connectivity, auditing security configurations, and investigating incidents. These tasks extend across the full Zscaler ecosystem, including products such as ZPA (private access) and ZIA (internet access).